**`network.ruleCallbacks` in srt**

`network.ruleCallbacks` is how programs that use the Anthropic Sandbox Runtime (srt) as a library take part in its network request rules. The callback `ruleCallbacks.ask` supplies the answer for requests that srt asks about. The callback `ruleCallbacks.holds` judges the `when` of a rule entry. If a library consumer supplies neither, both cases are refused.